A university's research computing team runs an LLM gateway that advertises many models, but Prakash wants staff to choose from only two of them in Claude Desktop. Asking people to ignore the rest hasn't worked.

In Claude Desktop on third-party (3P) with an LLM gateway, the `inferenceModels` key handles this. Left unset, the app discovers models from the gateway's `GET /v1/models` response. Once Prakash sets it, his explicit list replaces discovery as the source of the model picker.

Each entry has to carry the model ID that his gateway expects. With a LiteLLM-style routing prefix, for example, the ID would look like this:

```
bedrock/us.anthropic.claude-opus-5
```

Prakash copies the IDs from his gateway's routing setup, prefix included, and deploys the configuration.